`host_constraint` is an optional array of strings on the `ccr_agent_proxy_credential_created` activity, which the Compliance API records when a Claude Code agent proxy credential is created. It lists the host name patterns that the credential may be sent to. The array includes at most 100 entries, so it is paired with the boolean `host_constraint_truncated`, which tells whether the list was capped and omits some of the configured patterns. An abridged example:

```json
{
  "type": "ccr_agent_proxy_credential_created",
  "host_constraint": ["api.example.com", "*.example.com"],
  "host_constraint_truncated": false
}
```